A log line ending in `(creating)` marks the first message of a Managed Agents session, and one ending in `(restarting)` marks a later message to the same session, in the claude-quickstarts demo where a sandbox stays tied to its session. The sandbox is stopped once the worker exits and brought back when the next message arrives. Inside it, `ant beta:worker run` operates under the limits in `policy.yaml` and receives its per-session token on stdin. The script handling all this is `on-work.sh` in `openshell/`, the demo built on NVIDIA OpenShell sandboxes.